**Listing DHS countries, surveys, indicators, and more**

Countries, surveys, indicators, tags, survey characteristics, datasets, publications, geometry, and data updates each have a listing tool named after them in one Claude marketplace integration:

```
list_dhs_countries
list_dhs_surveys
list_dhs_indicators
list_dhs_tags
list_dhs_survey_characteristics
list_dhs_datasets
list_dhs_publications
list_dhs_geometry
list_dhs_data_updates
```

These nine account for most of a 14-tool set. The set belongs to the Demographic and Health Surveys (DHS) MCP, a Model Context Protocol integration through which AI tools query the public aggregate-indicator API of the DHS Program.